**`ant auth login` profile: a Ruby credential that is not renewed**

An `ant auth login` profile is a sign-in created with Anthropic's `ant` CLI, and the Ruby client can pick it up as its credential. It comes with a known limitation in the `anthropic` gem: through at least version 2.22.0, the client never renews that sign-in. The caveat matters to any Ruby application, Claude Managed Agents code included, that builds its client this way and has only the profile to authenticate with:

```ruby
require "anthropic"

client = Anthropic::Client.new
```